**Q: I'm new to this and don't want a build step. Where does the customer page pull the Zoom Cobrowse script from, and what is it called once it loads?**

The customer-side CDN example in the zoom-cobrowse-sdk skill, part of the partner-built Zoom plugin in `anthropics/knowledge-work-plugins`, loads the Zoom Cobrowse SDK from a URL that contains your SDK Key and ends in `2.13.2`. The relevant line of its loader snippet is:

```javascript
loadJs(`https://us01-zcb.zoom.us/static/resource/sdk/${ZOOM_SDK_KEY}/js/2.13.2`);
```

Here `ZOOM_SDK_KEY` is a constant set to your public SDK Key, and `loadJs` is the snippet's small helper that creates a script element. The loader registers the SDK on `window` under the global name `ZoomCobrowseSDK`, which is the name your page uses afterward.